# Briefing: size and shape of the Zoom Contact Center API

**Subject.** These figures come from `contact-center.md`, the endpoint inventory in the partner-built Zoom plugin for Claude, found in Anthropic's knowledge-work-plugins repository.

**Totals.** The inventory counts 278 endpoint operations over 157 path templates, sorted under 25 tags. An operation is one HTTP method on one path, and a tag is a named group of operations.

**Operations per tag.**

| Tag | Operations |
|---|---|
| Queues | 35 |
| Users | 22 |
| Address Books | 21 |
| Campaigns | 21 |
| Inboxes | 18 |
| Operating Hours | 14 |
| Teams | 14 |
| Variables | 13 |
| Asset Library | 12 |
| Flows | 11 |
| Reports V2 (CX Analytics) | 11 |
| Skills | 11 |
| Dispositions | 10 |
| Roles | 10 |
| Routing Profiles | 10 |
| Engagements | 8 |
| Regions | 7 |
| Reports (Legacy Reports) | 7 |
| Agent Statuses | 5 |
| Logs | 5 |
| Notes | 4 |
| Recordings | 4 |
| Call Control | 3 |
| Messaging | 1 |
| SMS | 1 |

**Points to note.** Queues leads with 35 operations, 13 more than second-placed Users. Address Books and Campaigns tie for third, and Inboxes completes the top five. Messaging and SMS sit at the bottom with a single operation apiece.

Reporting is split between two tags. Reports V2, labeled CX Analytics, holds 11 operations, and Reports, labeled Legacy Reports, holds 7, which makes 18 reporting operations in all.